An on-call engineer, Mariam Kovac, sees her project label lookup job logging only "400" and "403" with no further detail. She wants the alerts to say which specific failure occurred.

The Claude API's Get Project Tag Key endpoint (`GET /v1/organizations/apps/project_tag_keys/{project_tag_key_id}`) places its specific error code in the response body at `error.details.error_code`. Two codes are listed for it: `cmek_key_disabled`, which arrives with HTTP status 400, and `sandbox_egress_restricted`, which arrives with HTTP status 403.

Mariam should log that field next to the status. Her handler also needs a fallback, because this method, like any other, can return the general HTTP errors too. The endpoint belongs to the Admin API for project tags, in beta for eligible Claude Enterprise organizations.